Health insurance payers, whether Medicare Advantage, Commercial or Medicaid MCOs, review prior authorization requests from providers to check whether a service is medically necessary under coverage policies. Anthropic publishes a Claude Code skill that helps automate that review, with the limit that its output is draft only: a human professional has to confirm each recommendation, and final authorization decisions stay the payer's responsibility. This is the Prior Authorization Review Skill, found in the anthropics/healthcare repository on GitHub under `plugins/healthcare/skills/prior-auth`.